**Q: As I remember it, the bio-research plugin cuts the data down to 4,000 highly variable genes before resolVI training. Do I have that right?**

You do. Before training resolVI, the semi-supervised spatial model in scvi-tools, the scvi-tools skill in Anthropic's bio-research plugin selects highly variable genes (HVGs) with scanpy and subsets the data to them:

```python
sc.pp.highly_variable_genes(
    adata,
    n_top_genes=4000,
    flavor="seurat_v3",
    layer="counts"
)
adata = adata[:, adata.var['highly_variable']].copy()
```

The call sets `n_top_genes=4000`, uses the `seurat_v3` flavor and works on the `counts` layer. It runs after the Visium data has been loaded, filtered to spots with `n_genes_by_counts` above 200, and copied into `adata.layers["counts"]`.